**Is clinical-note-extract ready to feed results straight into patient-care decisions? I assumed anything in Anthropic's healthcare plugin had been clinically validated.**

It has not been. The clinical-note-extract skill belongs to Claude for Healthcare, an experimental plugin in the GitHub repository anthropics/healthcare. The plugin's README says that everything in it is under active development and provided as-is for evaluation against test or sandbox systems. It is not validated for clinical use, is not a medical device, and should not drive patient-care or coverage decisions without qualified human review.

What the skill does is structured extraction from clinical notes with span-level provenance and null-safety. Span-level provenance means each extracted value comes with the verbatim text it was taken from. Null-safety means an absent value is returned as an explicit null with a reason.